**Can I see when someone creates a new project tag, like a cost code?**

Yes. Claude projects use tag keys, a cost code being one example, and the Compliance API records the creation of a key as `claude_project_tag_key_created`. The activity identifies the new key through `claude_project_tag_key_id`, a tagged ID that looks like "tkey_01Ab...". It also includes an `actor` field and an optional `created_at`.

Filter the activity feed by type to list these events:

```
GET /v1/compliance/activities?activity_types[]=claude_project_tag_key_created
```

Results are paginated, and a page can hold fewer than `limit` activities while `has_more` is `true`, so keep paging until it is `false`. Later changes to a key, such as archiving it, appear under the separate type `claude_project_tag_key_updated`.